**Reusing a Claude API Python sample on Google Cloud**

Claude API code samples create the Claude API client and read an API key. To run one through a Google Cloud project with Claude Models on Google Cloud (Anthropic managed), change two things: the import and the line that constructs the client. The `messages.create` call keeps its shape, as this request to Claude Opus 5.6 shows:

```python
from anthropic import AnthropicGoogleCloud  # replaced import

client = AnthropicGoogleCloud()  # replaced constructor

message = client.messages.create(
    model="claude-opus-5-6",
    max_tokens=1024,
    messages=[{"role": "user", "content": "Hello, Claude"}],
)
print(message)
```

The replacement class in Python is the beta client `AnthropicGoogleCloud`, installed with `pip install -U "anthropic[google_cloud]"`.